**Q: When I edit a Datadog monitor by API, I believe I can send only the fields I'm changing. Is that so, and is there a dry run for new monitors?**

Yes to both, per the `datadog-api` skill's endpoint reference in Anthropic's claude-tag-plugins repository. `PUT /api/v1/monitor/{id}` updates a monitor from a partial body that contains only the changed fields. A new monitor is created with `POST /api/v1/monitor`:

```json
{"type":"metric alert","query":"avg(last_5m):...> 0.8","name":"...",
 "message":"@slack-oncall",
 "options":{"thresholds":{"critical":0.8,"warning":0.6},
   "notify_no_data":false,"renotify_interval":0}}
```

The body holds `type`, `query`, `name`, `message` and `options`, with settings such as `thresholds`, `notify_no_data` and `renotify_interval` under `options`. Sending that same body to `POST /api/v1/monitor/validate` checks it without creating a monitor.